A publisher's manuscript-feedback tool sends whole novels to Claude. The developer wants a shortlist of models that have room for at least 200,000 tokens and that support adaptive thinking, and she would like the list computed from live data.

The Claude Models API reports both properties, so one comprehension in the Anthropic Python SDK does the filtering, with `client` as the SDK client:

```python
[m for m in client.models.list()
 if m.capabilities and m.capabilities.thinking.types.adaptive.supported
 and (m.max_input_tokens or 0) >= 200_000]
```

The loop runs over the page object from `client.models.list()`, which auto-paginates. The first condition drops models whose `capabilities` is `None`. The second keeps models that support adaptive thinking. The third compares `max_input_tokens`, the context window, with 200,000, and `or 0` substitutes zero for an empty value. What remains are models with adaptive thinking and a context window of at least 200,000 tokens.